**A parent asked me whether the AI company sells kids' information or builds profiles on them. What's the answer for Claude for Teachers?**

Anthropic does neither. In Claude for Teachers, student data stays under your control or your district's, and Anthropic uses it only to provide the service. It isn't sold or shared, and it isn't used for advertising, for marketing, or to build a profile of a student. Anthropic also doesn't collect data directly from students, and student accounts aren't part of Claude for Teachers.

When a student or parent makes a request about their information, it is forwarded to you or your district to handle, and Anthropic helps you respond.